An operations engineer has inherited a colleague's prototype and wants to know which libraries it pulls in, how to launch it and which port it uses. The prototype is the Hello World Zoom App from the Zoom plugin, a partner-built Claude plugin in anthropics/knowledge-work-plugins. Its `package.json` names four dependencies and two scripts:

```json
"scripts": {
  "start": "node server.js",
  "dev": "nodemon server.js"
},
"dependencies": {
  "express": "^4.18.0",
  "cookie-session": "^2.0.0",
  "axios": "^1.6.0",
  "dotenv": "^16.0.0"
}
```

Express serves the routes, cookie-session holds the session, axios calls Zoom's endpoints and dotenv loads the `.env` settings. The `start` script runs plain Node, while `dev` runs nodemon. For the port, the server reads the environment first and falls back to 3000:

```javascript
const PORT = process.env.PORT || 3000;
```